Everything looked healthy when a gym franchise's developer started a fifth host to carry Claude's requests to the class-booking tools. Days later, one host was turned away while reconnecting, with no recent deployment to blame.

A Claude Enterprise MCP tunnel accepts 4 tunnel clients at a time, and each pod or host that runs the tunnel stack counts as one. Exceeding that number may not fail immediately: above 4, a tunnel client can connect at first and be refused at a later reconnection. The clean start of the fifth host proved nothing.

The safe number is three at most, counted across all clusters and hosts, because a change can add one more client. The developer should total the pods and hosts serving this tunnel everywhere and scale down to three.